`agent-email-patterns` is one of the components included in AgentMail, the Claude marketplace plugin that gives an agent its own email address. It covers architecture patterns for AI agents that communicate over email. Its topics include why agents need dedicated inboxes rather than human email accounts, the tradeoffs among infrastructure and providers, and the one-inbox-per-agent pattern.